**How can I tell whether our company's post will suit the Mastodon server we're on before someone publishes it?**

The Mastodon Posts Skills - Automations.app plugin, made by Automations.app and listed in the Claude marketplace, has a skill for this check: `mastodon-instance-norms-review`. An instance is a Mastodon server. According to the listing, the skill reviews whether an organic brand post fits the selected server's local rules, its culture and its moderation expectations. The timing is part of the description, since the review takes place "before any human publication." It is also tied to one chosen server, so the post is judged against the norms of the server that has been selected. This skill is one of the plugin's 12 Mastodon Agent Skills.